**`ValueError("Too many attendees (max 10)")` in an example Claude calendar agent**

This exception comes from `run_tool`, an application-written Python dispatcher, when `create_calendar_event` receives more than 10 attendees. The same function raises `ValueError(f"Unknown tool: {name}")` for a name it does not recognize. The loop returns the exception text to the Claude API in a `tool_result` with `is_error` set. Asked to invite 15 people, `claude-opus-5-6` is expected to read the error, explain the 10-attendee limit, and offer either two sessions or a choice of 10 people.

```python
def run_tool(name, tool_input):
    if name == "create_calendar_event":
        if "attendees" in tool_input and len(tool_input["attendees"]) > 10:
            raise ValueError("Too many attendees (max 10)")
        return {"event_id": "evt_123", "status": "created", "title": tool_input["title"]}
    if name == "list_calendar_events":
        return {"events": [{"title": "Existing meeting", "start": "14:00", "end": "15:00"}]}
    raise ValueError(f"Unknown tool: {name}")
```